**Alerting on urgent mail from the boss**

Two conditions must hold before this email-agent demo listener (`anthropics/claude-agent-sdk-demos`) does anything with a new message. The sender has to include "boss@company.com", and the subject, once lowercased, has to contain "urgent", "asap", "important" or "critical". A match produces a `priority: "high"` notification and a call to `context.starEmail(email.messageId)`. The TypeScript file behind this behavior is `boss-urgent-watcher.ts`, configured as follows.

```typescript
export const config: ListenerConfig = {
  id: "boss_urgent_watcher",
  name: "Boss Urgent Email Watcher",
  description: "Notifies immediately when boss sends urgent emails",
  enabled: true,
  event: "email_received"
};
```